# Forecast accuracy and systematic bias

A budget and a forecast serve different purposes in the variance-analysis skill of Anthropic's finance plugin, which is part of the knowledge-work-plugins repository. The budget is set when the year begins and typically stays unchanged, which suits it to board reporting, compensation decisions and annual performance measurement. The forecast is refreshed monthly or quarterly to capture current expectations, so comparing actuals with it supports operational management and brings emerging issues to light.

To improve planning, the skill recommends tracking how accurate forecasts prove to be over time. It defines two measures:

```
Forecast Accuracy = 1 - |Actual - Forecast| / |Actual|

MAPE (Mean Absolute Percentage Error) = Average of |Actual - Forecast| / |Actual| across periods
```

As a hypothetical illustration, a forecast of $95K against an actual of $100K has an error of 5% and an accuracy of 95%. Averaging such errors across periods yields MAPE.

The way variances evolve over the year can also reveal systematic bias, and the skill reads five patterns. Consistently favorable results may mean that the budget was too conservative, a practice known as sandbagging. Consistently unfavorable results may mean that the budget was too aggressive or that there are execution issues. An unfavorable variance that keeps growing points to deteriorating performance or unrealistic targets. A shrinking variance is the normal pattern, reflecting forecast accuracy that improves through the year. Volatile variances suggest an unpredictable business or a poor forecasting methodology.

None of this constitutes financial advice; the skill asks that qualified financial professionals review analyses before they are used in reporting.